**Q: I'm fairly sure the Anthropic Terraform provider validates the Bedrock project up front, the same way it validates the AWS account. Am I remembering that correctly?**

Only the account gets that check. With Claude Managed Agents on Amazon Bedrock, the provider stops when your AWS credentials don't belong to `aws_account_id`, but it never confirms that the project named in `workspace_id` is real. A nonexistent project surfaces when a run reads or deletes a resource: the run stops with `Cannot tell whether the resource exists`, and Terraform keeps that resource in state.

When you see the message, compare `workspace_id` against the project you intended (`default`, or an ID that starts with `proj_`), check `aws_region` as well, and run the command again. Reserve `terraform state rm` for a resource that is gone.